**Timeline: how Anthropic's agent building blocks developed**

**2023: the API.** Anthropic opened Claude to developers with a deliberately simple interface, summed up as "tokens in, tokens out." A developer sent a prompt, Claude returned a completion, and the harness and infrastructure around it were the developer's to build. The API grew richer over the years while its contract stayed fixed: one request, one model turn, and the application decides what happens next.

**Homegrown loops.** As people wanted Claude to carry tasks all the way through, they wrote their own agent loops on the API: ask the model what to do, run the tool, feed the result back, repeat. They also built and deployed the scaffolding, which may need tuning as models evolve. Anthropic's Applied AI team considers this sensible for agents requiring full customization, but says that optimizing harnesses became tedious for more predictable, less complex workloads.

**2025: Claude Code.** This agentic coding tool lets Claude interact directly with a codebase. It contained Anthropic's own harness, comprising the loop, tool execution, subagents, context management and the rich capabilities that made it an effective agent.

**Next: the Claude Agent SDK.** Developers wanted similar machinery for agents in other domains, so Anthropic released the SDK, which lets teams build on what runs Claude Code instead of maintaining a loop themselves. According to Anthropic, this was when agents became practical for many teams, because the harness came already tuned for Claude, included infrastructure primitives and kept improving as Claude Code did.

**Then: Claude Managed Agents.** This suite of composable APIs for building and deploying production-grade agents pairs a performance-tuned harness with production infrastructure. Anthropic says it lets teams go from prototype to launch in days rather than months.